At a freight company, a Python service labels incoming shipment emails with Claude Haiku 5.5. The engineer wants a startup check that prints whether the model can skip its reasoning step, and which setting does that, before any mail is processed.

The Models API reports support for each `thinking.type` value that turns off thinking. With the Anthropic Python SDK, retrieve the model, confirm that `capabilities` is present, and read the `supported` flag on `disabled` and on `between_tools`:

```python
client = anthropic.Anthropic()

model = client.models.retrieve("claude-haiku-5-5")

if model.capabilities:
    types = model.capabilities.thinking.types
    print("disabled:", types.disabled.supported)
    print("between_tools:", types.between_tools.supported)
```

The check matters because a Messages API request carrying an unsupported value returns a 400 error. Claude Haiku 5.5 takes `disabled`, at `high` effort or lower.